The reconciliation script at a document-translation service on the Claude API assumes that whenever Anthropic keeps a message past normal retention, a person must have started it. The script writes "retained by reviewer" on every such record.

That label can be wrong. Under Access Transparency, which reports Anthropic's access to customer content through the Compliance API Activity Feed, the record is a `cmek_preserve` event. Preservation ordinarily follows human review of the content, but the event is written whether a human reviewer or an automated safety pipeline initiated it. Its meaning is that the content's retention state changed, independent of who changed it. The developer should use a neutral label such as "preserved" and rely on `anthropic_access` events for human views. Automated processing never generates `anthropic_access` events, and `cmek_preserve` is the one event that it can initiate.